With only one procedure to share, a solo developer of a plant-watering reminder app saw no need for an extra folder. He saved his changelog instructions as `.claude/skills/SKILL.md`, mounted the GitHub repository, and found that the agent never mentioned them.

Claude Managed Agents (beta) looks for repository skills, which are instruction packages the agent uses when relevant, at exactly `.claude/skills/<skill-name>/SKILL.md`. Each skill needs its own directory directly under the root `.claude/skills`. His file had no skill directory around it, so the scan at session start passed over it. The fix is a move:

```text
Missed:     .claude/skills/SKILL.md
Discovered: .claude/skills/changelog/SKILL.md
```

After committing, he has to start a new session, because the scan runs once per session. Discovery also requires a cloud sandbox and the agent's `read` tool, which is on by default.